Before translating anything, an Etsy seller may want to know what languages the shop already has turned on and which language should come first. Questions like these, along with general ones about Etsy languages, about selling abroad or about where to begin with translations, are handled by a specific skill in the Claude marketplace plugin Translate Listings for Etsy. That skill, which displays the shop's enabled languages and helps pick the first ones to translate into, is `choose-languages`.